If skills stored in a repo fail to appear in a Claude Managed Agents (beta) session, three conditions are worth checking. The session has to run in a cloud sandbox, since loading skills from a mounted GitHub repository is limited to those. The skills have to exist in the revision checked out when the session started, because discovery happens once and is not repeated. And they have to sit in the right directory: `.claude/skills` at the repository root.